**Pre-approving tools, and one syntax everywhere**

To pre-approve tools when running Claude Code from a script, pass the `--allowedTools` CLI flag. A rule written for that flag needs no translation elsewhere. It also works for `--disallowedTools`, for the settings keys `permissions.allow` and `permissions.deny`, inside `/permissions`, in a skill's `allowed-tools` frontmatter, and in the `allowedTools` and `disallowedTools` options of the Agent SDK. All of these places share one syntax, `ToolName(specifier)`, as in `WebFetch(domain:example.com)`, where the specifier's meaning depends on the tool.